**Worked example: a cancellation and a crash in one MCP stdio session**

This example follows a Model Context Protocol (MCP) client using the stdio transport of specification version 2026-07-28.

**Start.** The client launches the server as a subprocess. From then on it writes JSON-RPC messages to the server's `stdin` and reads the server's JSON-RPC messages from `stdout`.

**Subscribe.** The client sends a `subscriptions/listen` request. Notifications for that subscription arrive on `stdout` among everything else the server writes. To tell which subscription each belongs to, the client reads `io.modelcontextprotocol/subscriptionId` from `_meta`, which it MUST use for this purpose.

**Cancel.** The client sends two more requests, with IDs 7 and 8, and the user abandons request 7. Stdio is a single shared bidirectional channel, so request 7 has no stream of its own to close. The client MUST send a `notifications/cancelled` notification referencing ID 7. The server SHOULD stop that work as soon as practical, and it MUST NOT send any further message for request 7.

**Crash.** The server process exits unexpectedly while request 8 is still in flight. The client restarts it, as it SHOULD. The protocol is stateless, so request 8 is simply lost, and the client can retry it against the fresh process.

**Recover.** The subscription did not survive the old process. The client re-establishes the `subscriptions/listen` stream after the restart.